**Questions and answers on the claude-automation-recommender MCP catalog**

The claude-automation-recommender skill in the Claude Code Setup plugin includes a reference of common MCP (Model Context Protocol) servers, which connect Claude to outside tools and services. These answers follow that reference.

**An MCP server seems misconfigured in Claude Code. What helps find the cause?**
Run `claude --mcp-debug`. The reference names this command as the way to identify configuration issues.

**Which server fits a project that generates PDF reports from HTML?**
Puppeteer MCP. It is meant for headless browser automation and web scraping, and its other listed cases are data extraction and headless testing in CI environments.

**A service uses raw PostgreSQL with no ORM layer. What is recommended?**
PostgreSQL MCP, which gives direct database access. The skill also suggests it for migrations, for analysis tasks that involve complex queries and for debugging data problems by looking at the actual data.

**Is there a separate entry for Neon?**
Yes. Users of Neon serverless Postgres are pointed to Neon MCP.

**Which servers cover edge databases?**
Two entries mention them. Turso MCP is for users of the Turso/libSQL edge database. Cloudflare MCP covers D1, Cloudflare's edge SQL database, and is listed under cloud infrastructure instead of databases.

**What else leads to a Cloudflare MCP recommendation?**
Besides D1, the skill looks for Cloudflare Workers, used for edge functions; Pages deployments, used for static site hosting; and R2, used for object storage.